`CancelBatchInference`, `ArchiveAgent`, `ArchiveSession` and `ArchiveWorkspace` are dedicated lifecycle actions in the `aws-external-anthropic` IAM namespace of Claude Platform on AWS. Each authorizes a `POST` to a sub-path: `/v1/messages/batches/{id}/cancel`, `/v1/agents/{id}/archive`, `/v1/sessions/{id}/archive` and `/v1/organizations/workspaces/{id}/archive`, in that order. CloudTrail counts `ArchiveWorkspace` as a Management event (control plane) and the remaining three as Data events (data plane).